After a sandbox failed to come up, a data engineer's script sent his opening instructions a second time, assuming the first copy had been lost. His sessions attach a folder of survey files from S3, and the resend should be removed.

With Claude Managed Agents on Amazon Bedrock (beta), a `POST /anthropic/v1/sessions` request behaves in a particular way when the session has an `s3_mount` or `s3_object` resource and the request carries `initial_events`, the user messages sent at creation. The request tries to start the sandbox but returns without waiting for it. A sandbox that does not start does not prevent the session from being created, and the messages the session accepted in `initial_events` are kept. He should not send them again. To learn why the start failed, he reads the session's `session.error` events.